# Troubleshooting: Claude Desktop after automatic import

These entries apply to Claude Desktop devices that moved to the Enterprise Admin Console with automatic import, which copies a user's earlier work on the device into the organization.

**A scheduled task appears twice.** An admin likely turned on **Automatically import earlier third-party sessions** after users had signed in. Each device then migrated at the next app start, and tasks that users had made again were duplicated. The earlier copy can be off, or both can run, so have users review their scheduled tasks. Turning the switch off doesn't undo this, because migrated devices keep their items.

**An attached file is missing.** Claude Desktop 5.11492.0 or later brings over Claude tab and Code tab sessions in their custom sidebar groups, with tasks keeping their connected folders. Files attached to Code sessions don't migrate, and neither do some Claude tab attachments. These include configuration files such as `CLAUDE.md`, `.mcp.json`, and `.env`, and files that a nearly full disk had no room for.

**A removed plugin is back.** On versions before 20.10192.0, plugins that the organization installs automatically are installed and turned on again. A user's choice to turn off or remove them carries over only on 20.10192.0 or later.

**A connector asks for sign-in.** Sign-ins to connectors that ask users to click **Connect** aren't migrated. When users sign in with your identity provider (OIDC), every connector they had signed in to asks again. For a server that accepts a token in a header, a **Headers helper script** is an alternative.

**A local session was left out, or claude.ai conversations are wanted.** Turn on **Enable import** (off by default) under **Claude.ai data import** on the **Capabilities** page. Users can then import both with the import wizard.